A single experiment can become a survey. One CRISPR mutant grows into a genome-wide screen with transcriptomic readout, one imaged condition grows into high-throughput imaging across thousands of conditions, and one mutated enzyme gives way to kinetic measurements across an entire enzyme family. Anthropic's Bio-Research plugin presents this move, scaling up a one-off perturbation or measurement, as a prompt for generating research ideas. Its scientific-problem-selection skill names it Intuition Pump #1, "Make It Systematic".